The External Storage object stands for a record, kept by Anthropic, of a bucket used for customer-owned storage in Enterprise Frontier Safeguards (EFS, beta). You meet the term in the Admin API when you set up Amazon S3 storage for a workspace's Sealed Safety Data. It should not be confused with the bucket. The Amazon S3 bucket is a resource that you create yourself, in your own cloud account, along with its encryption key.